Gabriela is an Owner at a hospital research institute whose Claude organization has HIPAA compliance enabled. A researcher asks for Claude's scientific analysis tools and assumes the institute's existing agreement with Anthropic covers whatever he uploads.

It does not. Claude Science, the beta feature that adds research tools to Claude, is not HIPAA eligible and isn't covered under the organization's Business Associate Agreement (BAA). The exclusion includes the files users add and the code Claude runs on Anthropic's servers.

Two rules follow for Gabriela. The institute must keep protected health information (PHI) out of Claude Science, and she should give access only to members who don't use PHI in Claude. If this researcher handles PHI in Claude, he shouldn't get access. Where Claude Science is available, an Owner can still choose to turn it on, at the organization's own risk.